**Exact tool names for payments and orders in the Razorpay Claude plugin?**

The Razorpay plugin for Claude lists three tools in each group. For payments, they are `fetch_payment`, `fetch_all_payments` and `fetch_payment_card_details`. For orders, they are `fetch_order`, `fetch_all_orders` and `fetch_order_payments`. Each group has a singular name, a `fetch_all_` name and one more specific name: card details on the payment side, and order payments on the order side. These six belong to the 24 tools shown on the Razorpay listing in the Claude marketplace, which says merchants can query payments and orders through natural conversation.